**A clean test run doesn't finish the upgrade**

Every request in a test suite can come back successfully while the application behaves differently than it did a day earlier. Reasoning from earlier turns may be gone because the API dropped thinking blocks. The same prompts may consume a different number of tokens. Requests that set no effort level may run at `medium`, where Claude Sonnet 4.6, Claude Sonnet 5 and Claude Sonnet 5.5 used `high`. These are the non-error changes in a move to Claude Sonnet 5.6, and they need review separately from the settings that return a 400 error.